Once a year, the lead developer at a brewery-management software shop deletes old secrets and generates fresh ones. This year's list includes the AWS KMS key that encrypts the data of the company's tasting-notes writer, which runs on the Claude API.

That key has to come off the list. It is a customer-managed encryption key (CMEK), meaning a key in the company's own AWS account that Anthropic has been given access to. If it is deleted, Anthropic can't recover the data it protects.

Creating a fresh key and switching over isn't available either. On Claude Platform, a key attached to a workspace can't be removed from that workspace or replaced. Claude Enterprise has the same rule at the organization level: an added key can't be removed or replaced, and deleting it leaves the protected data unrecoverable.